**Slow loops in cross-session messaging**

Cross-session messaging lets Claude Code sessions send text to each other, and its loop throttling does not stop a slow loop on one machine. Two sessions on the same machine that answer each other slowly enough not to be throttled can exchange thousands of messages without any prompt from the user. Each delivered message counts toward usage. The exchange stops when the user ends one of the sessions or stops it from receiving messages.